`database.url` holds the servers' database connection string in a Kubernetes deployment of self-hosted Claude Managed Agents. Pointing it at the database itself gives a direct connection, one way to leave PgBouncer transaction mode before upgrading to 0.20.0. On Docker Compose, change the servers' connection string in the same way. Edit the files of both the old and the new release, so that a rollback connects directly too. Then apply the change only to the release that is currently running.